Priya leads a small investment team that already pulls company financials into Claude from Daloopa and public comparables from S&P Global. The data arrives without manual gathering, but her partners want to know whether Anthropic offers anything further for a firm like theirs.

The offering to look at is Claude for Financial Services. Connectors, the links that give Claude access to financial data providers, cover the data side of her team's work. Claude for Financial Services adds expanded services on top of that ability to connect to financial data tools. The additions are specialized Skills for institutional-grade analysis and frameworks, such as those for financial analysis or valuation, and expert implementation support through tailored onboarding, training, and best practices. Priya can describe it to her partners as financial data connections plus Skills and expert support.